The worktree binding is the link between a Claude Code session and the git worktree, or isolated checkout, that it ran in. When Claude Code clears this binding during a resume, it records the clear in the session transcript. That record depends on transcript writes being allowed. If you suppress transcript writes, the interactive resume message changes: it says that the binding could not be cleared and that Claude Code will re-check the worktree on a later resume.